Four things belong in a vulnerability report about Anthropic's plugin for financial advisors. The reporter describes the issue, gives the steps that reproduce it and explains what its potential impact is. A suggested fix is the fourth item, included when the reporter has one to offer. This list is set out in SECURITY.md, the security policy of the anthropics/claude-for-financial-advisors repository, where the Claude for Financial Advisors plugin is published.